The GitHub plugin for Claude Code has several key capabilities, according to its listing in the Claude plugin marketplace. It can create and update issues and pull requests, and it supports reviewing code with AI assistance. The plugin also monitors GitHub Actions workflows, analyzes build failures and manages releases.